**Tidying refused content before continuing it**

A calendar-scheduling assistant is refused just after requesting a tool call that never got a result. Its Python developer wants a second Claude model to carry on from the partial reply.

Fallback credit (beta, Messages API, `fallback-credit-2026-07-01` on both requests) allows that when `fallback_has_prefill_claim` in `stop_details` is `true`. The refused `content` goes back as the last assistant message, but it needs two cleanups, in order. Leave out tool calls without a result, then strip whitespace from the end:

```python
def continuation(content):
    blocks = [block for block in content if block.type != "tool_use"]
    if blocks and blocks[-1].type == "text":
        blocks[-1] = blocks[-1].model_copy(update={"text": blocks[-1].text.rstrip()})
    return {"role": "assistant", "content": blocks}
```

Filtering comes first because it can change which block is last. The `if` skips trimming for an empty list or a final block that isn't `text`. Send the result with the refusal's token.